With a Foundry resource name and a Foundry API key, a developer can delete a Skill in one curl request. The key is passed directly in a header called `api-key`, with no `Bearer` prefix, and the skills path sits under `/anthropic` on the resource's `services.ai.azure.com` host:

```bash
curl https://$ANTHROPIC_FOUNDRY_RESOURCE.services.ai.azure.com/anthropic/v1/skills/$SKILL_ID \
    -X DELETE \
    -H 'anthropic-version: 2026-10-21' \
    -H "api-key: $ANTHROPIC_FOUNDRY_API_KEY"
```

This is how the Claude API's Delete Skill endpoint is called on Microsoft Foundry.